Events, in Claude Managed Agents (beta), are the messages exchanged between an application and the agent. They include user turns, tool results and status updates. The application sends each user message as an event. Claude then runs tools autonomously, and results stream back to the application through server-sent events (SSE). Events are one of the product's four core concepts, alongside agent, environment and session.